CloudTrail data events, when turned on for an Enterprise Frontier Safeguards (EFS) bucket, record every delete a role makes, naming the role and its source identity. Lifecycle expiry does not show up in them. The record is relevant because anyone in the AWS account who can create IAM roles, or who holds wide S3 and KMS rights, can read transcripts, review files and file metadata, delete files, and cut off Anthropic's access.